**Q: I'm new to the Claude Agent SDK, and my agent sometimes starts its first turn while an MCP server is still connecting. Can I choose how long it holds off?**

Yes. Put the `CLAUDE_CODE_MCP_STARTUP_WAIT_MS` environment variable in the `env` option, which requires Claude Code v2.1.274 or later. In TypeScript:

```typescript
const options = {
  env: {
    CLAUDE_CODE_MCP_STARTUP_WAIT_MS: "5000"
  }
};
```

The first turn now waits up to 5,000 milliseconds for stdio, HTTP, and SSE servers that are still connecting, wherever you configured them. The variable shortens the wait as well as lengthening it, and `0` skips it. Three waits remain at any value: a server providing your `permissionPromptToolName` tool, an in-process SDK server, and a still-connecting named server (for example, one with a tool listed in `allowedTools`).